**Our launcher logs on the SSH host show calls with just a path and `--version`, and none of the usual variables. What is that, and what should the launcher do?**

That is the version check from Claude Desktop on 3P. Its remote server on the host runs your corporate launcher with the Claude Code engine's path and `--version`, under a time limit, when Claude Desktop places the engine on the host or checks the one already there.

Have the launcher run that path with `--version` and exit with the status Claude Code returns. The missing variables are expected: Claude Desktop gives this run none of the ones it sets for a session, `ANTHROPIC_BASE_URL` among them. The launcher must not fail this run because they are absent.